**Adding, reading and changing an organization plugin from Rust**

Adding a plugin to an organization means a `POST` to `/v1/organizations/plugins`. Reading an existing one is a `GET` on `/v1/organizations/plugins/{plugin_id}`, and changing it is a `POST` to that plugin-specific path. Every one of these requests gives back a `Plugin`. In Anthropic's Rust SDK they correspond, in order, to `create(PluginCreateParams)`, `retrieve(PluginRetrieveParams)` and `update(PluginUpdateParams)`, all found on `client.organization().plugins()`.

```rust
// params: PluginUpdateParams
client.organization().plugins().update(params).await
```